If fewer than half of a class identify the author's purpose on a sourcing organizer, the teacher stops and models the HAPP frame aloud before students write the claim paragraph. That scenario illustrates a check tied to a named artifact and a named trigger, placed during sourcing or analysis work. A vague instruction such as "Circulate and observe" is rejected. The scenario is the example that Anthropic's `k12-lesson-differentiation` skill gives for the mid-lesson checkpoint it requires in the Formative Check of a social studies teacher plan.